`Update` behaves consistently across the beta sub-resources of Claude Tag bundles in the Anthropic Go SDK. On `Plugins`, `Repositories`, `Credentials` and `Domains`, all under `client.Beta.Organization.ClaudeTag.Bundles`, the method sends HTTP POST, and its path is identical to the one that the same resource's `Get` method reads from.

```text
Plugins.Update       POST /v1/organizations/claude_tag/bundles/{bundle_id}/plugins
Repositories.Update  POST /v1/organizations/claude_tag/bundles/{bundle_id}/repositories
Credentials.Update   POST /v1/organizations/claude_tag/bundles/{bundle_id}/credentials/{credential_id}
Domains.Update       POST /v1/organizations/claude_tag/bundles/{bundle_id}/domains/{domain_id}
```